A logistics company on a Claude Enterprise plan has dozens of plugins in use by dispatchers and warehouse managers, and its platform engineer tracks them in a spreadsheet that is out of date by Friday. She wants a script that knows what exists and ships updates from the company's build system.

The Plugins API covers this work for Claude Enterprise organizations. With it she can inventory the organization's plugins, publish plugins and new versions from her own pipelines, choose which version members are served, and control who can use each plugin. It also lets her download plugin files for review and check a Git marketplace before connecting it. Her spreadsheet can be replaced by a job that calls `GET /v1/organizations/plugins` with an Enterprise Admin API key, and her release pipeline can upload new versions with `POST /v1/organizations/plugins/{plugin_id}/versions`.